**How to deploy `market-researcher` as a Managed Agent**

These steps apply to the `market-researcher` template in Anthropic's anthropics/financial-services repository. The template has the same source as the Cowork plugin of the same name, and its directory, `managed-agent-cookbooks/market-researcher`, is the cookbook for deploying that agent through `POST /v1/agents`.

1. Change into the template's directory, because the path to the deploy script is relative to it.
2. Export three environment variables: `ANTHROPIC_API_KEY`, `CAPIQ_MCP_URL` and `FACTSET_MCP_URL`.
3. Run the deploy script with `market-researcher` as its argument.

```bash
export ANTHROPIC_API_KEY=sk-ant-...
export CAPIQ_MCP_URL=... FACTSET_MCP_URL=...
../../scripts/deploy-managed-agent.sh market-researcher
```

The script uploads skills, creates the leaf workers, and calls `POST /v1/agents` with the resolved config.

CapIQ and FactSet are the template's two connectors, and both are read-only. They belong to one tier of the agent, the one made up of `comps-spreader` and the orchestrator. That tier works with the `Read`, `Grep`, `Glob` and `Agent` tools and does not touch untrusted documents such as third-party reports.

Once the agent is deployed, runs are started with steering events, for which this agent uses the form `Primer: <sector or theme>, angle: <text>`. Examples are in `steering-examples.json`, which ships with the template. The template's README suggests two patterns: kick off a run from a research-queue event, or fan runs out across a coverage map.